**I was browsing anthropics/claude-plugins-official and figured `/external_plugins` must be purely third-party stuff. Is that the case?**

Not purely, because the folder holds two kinds of plugins. One group is third-party plugins that were added to anthropics/claude-plugins-official before submissions moved to claude.ai/directory/manage. The other group is Anthropic's channel plugins, of which the README names four: Discord, fakechat, iMessage and Telegram. So some of Anthropic's plugins sit in `/external_plugins` despite the folder's name. The repository's other plugin folder, `/plugins`, contains the internal plugins developed and maintained by Anthropic. New third-party plugins go through claude.ai/directory/manage.